The figures a user sees when deciding on latency changes for a Claude API workload are not the measurements taken while candidates were being selected. They come from a fresh pass at the very end, in which the two selected setups (best at today's cost or less, best within the cost limit) run once more. In a measured latency search this last stage is the final re-run, and the choice afterward belongs to the user.